The policy-starter skill in Anthropic's ai-governance-legal plugin checks `## Matter workspaces` in the practice-level `CLAUDE.md`. If `Enabled` is `✗`, the default for in-house users, it works from practice-level context. If workspaces are enabled but no matter is active, Claude is told to ask which matter applies, offering `/ai-governance-legal:matter-workspace switch <slug>` or the reply `practice-level`. Outputs go to `~/.claude/plugins/config/claude-for-legal/ai-governance-legal/matters/<matter-slug>/`. Another matter's files are never read unless `Cross-matter context` is `on`.